**Q: Our platform team already operates a CA and issues server certificates from it daily. Will anything they issue do for an MCP tunnel in Claude Enterprise?**

Don't assume so. MCP tunnels in Claude Enterprise come with certificate requirements, and those rules apply at two levels: to your CA (certificate authority) and to the server certificate. Both have to comply. A server certificate that meets its rules doesn't settle whether the CA meets its own, and a compliant CA doesn't settle the question for the certificate. Give your platform team Anthropic's certificate requirements for MCP tunnels and have them check the CA and the planned server certificate separately before you use either with the tunnel.